A customer-success lead at a hotel-revenue forecasting vendor drafts an automated email that would give every account a link to apply to Anthropic for zero data retention (ZDR), the same day the account's user profile is created.

Claude Platform's end-customer application path calls for a narrower list and a different order. Links go only to end customers who need ZDR and are likely to qualify: established companies that Anthropic can verify from public records, with a direct agreement with the vendor, using the product for their own internal business use. For each such hotel group, the vendor first sends Anthropic's "Apply from a vendor's link" guide so the customer can gather what the application asks for. When the customer says it's ready, the vendor creates the enrollment link for its user profile.